**Is there a way to hook Claude up to Seismic?**

Yes. The Claude marketplace lists a plugin called Seismic, and its one-line description reads "Connect Claude to Seismic MCP for generative search." The listing also refers to it by a longer name, the Seismic MCP Connector for Claude, and the page at claude.com/marketplace/plugins/seismic carries an "Add to Claude" link.

Generative search is the stated purpose, and the tool names reflect that. Two of the connector's three tools begin with that phrase: `generative_search_for_retrieving_contents` and `generative_search_for_answer_or_summary`. The third is `generate_livesend_link`.